Missing rules, heavy reliance on the default rule, questionable postings and unbalanced clearing flows can each be spotted in one Tres Finance export. Gaps show up as `no_account_matched` errors. How much traffic reaches the default, and which rules are doing work, appears in the spread of the `COA Mapping Rule` column. Per-account debit and credit figures serve as a check on accounting sense, while clearing account net balances reveal imbalances. These four readings of the presync report come from the TRES Finance plugin's `tres-erp-rule-suggestions` skill.